**Q: Whenever I want Claude Code to look at some code, I copy the whole file into my prompt. Is that the best way to do it?**

No, pointing at the file is usually cheaper. In Claude Code, anything you paste stays in context, in full, for the rest of the session. Because the conversation so far is resent to the model on every turn, a pasted file keeps consuming tokens long after you needed it. Give Claude the path instead, and it can open the file, read selectively and focus on the part you care about. Rather than pasting the contents of `auth.ts`, write this:

```
look at the validateToken function in src/auth.ts
```

Naming both the function and the path tells Claude where to look.